**Q: I wrapped my whole Managed Agents call in a retry policy (C#). If the event stream dies, it starts over and posts the prompt again. Anything wrong with that?**

Yes: the user message must not go out a second time. With Claude Managed Agents (the beta methods under `client.Beta.Sessions`), the event stream can close or throw while the agent's turn is still unfinished, and a stalled stream surfaces as `TaskCanceledException`. Neither outcome tells you that the turn is over.

Narrow the retry so it covers only the connection. Open a fresh stream on the same session, read the session's status and event history to see where things stand, and continue from there. Treat a quiet exit the same way: if `await foreach` over `stream.Enumerate()` finishes before an event ended the turn, reconnect.